Elena is sketching her first agent on the Claude API, a helper for a community library that updates a spreadsheet file, calls a booking API and clicks through a web form. Her whiteboard lists every action the agent can take, and nothing about what comes back.

One question belongs next to each action: "How will Claude know if this action worked?" Developers should always ask it when designing an agent, because Claude cannot see outcomes unless the design lets it. The answer takes the form of tools and instructions that allow Claude to observe results, and this holds whether the agent works with files, APIs or user interfaces. Elena's helper uses all three. She can have Claude read the file before modifying it, check the booking API's response for the expected data, and take a screenshot after each form interaction.